**Setting up a new self-hosted Agent Proxy instead of updating in place**

A new self-hosted Agent Proxy, on a machine of its own, is the route to take when an existing proxy for Claude Code fails the conditions for an in-place update. Those conditions cover who can change the proxy, what privileges its account has, and whether its systemd unit runs anything as root. Keep the old proxy running, with its account, files, and key, until a runner's session has worked through the new one. The exception is an old proxy that may be exposed.